**Matching hook output to OpenTelemetry events**

To line up what a Claude Code hook (an automatic handler for a lifecycle event) produced with telemetry for the same user prompt, you need an identifier that both sides share. OpenTelemetry events carry it as the `prompt.id` attribute. The hook's JSON input carries the same UUID under the name `prompt_id`, and it refers to whichever prompt Claude Code is processing at that moment. Before the user has entered anything, the key is missing from the input, so a script should allow for its absence.

```json
{
  "session_id": "abc123",
  "prompt_id": "550e8400-e29b-41d4-a716-446655440000"
}
```